Each time Luis restarts his notebook, the test tasks Claude wrote for him disappear and he has to ask for a new batch. He wants to keep one set for the rest of his prompt testing.

The Claude Academy course "Claude with Google Cloud's Vertex AI" saves the evaluation dataset, the inputs used to test a prompt, to a file. In Python, with `json` imported:

```python
dataset = generate_dataset()

with open('dataset.json', 'w') as f:
    json.dump(dataset, f, indent=2)
```

`generate_dataset()` is the course's function that asks Claude for test cases and returns them as parsed JSON. Running this code creates `dataset.json` in the notebook directory, containing all the test cases. Luis can then reuse that file in the next steps of his prompt evaluation workflow.